**Z, the minutes in an eval's scope line**

Z is the expected duration in the one-line summary of a planned eval run for a Claude app: "N cases × R reps on `<model>`, ~Z minutes". It is calculated, never guessed. A pilot of M cases is timed end-to-end, and the result is scaled up:

```
(pilot wall-clock) × (N cases / M pilot cases)
```

In the summary, N is the case count and R is the number of repetitions per case.